**Where the Zoom plugin's list of Events endpoints comes from**

To find out which endpoints Zoom offers for Events, the partner-built Zoom plugin for Claude relies on Zoom's own OpenAPI JSON at https://developers.zoom.us/api-hub/events/methods/endpoints.json, part of the Zoom API Hub. Each method and path is generated from the `paths` object in that official document. The resulting inventory is kept in Anthropic's `knowledge-work-plugins` repository on GitHub, inside the Zoom plugin, as the reference file `skills/rest-api/references/events.md`.